**Avoiding type mistakes in a TRES export query**

Values that look like text are not always `String` in TRES Finance's GraphQL exports. `"CSV"` or `"XLSX"` must be declared as `$outputFormat: ReportOutputFormat`, and ISO 8601 bounds as `$timestamp_Gte: DateTime` and `$timestamp_Lte: DateTime`. Lists of identifiers go the other way: `identifier_In`, `children_Asset_AssetClass_In` and `children_BelongsTo_In` take `[String]` rather than `[ID]`. Plain `String` is correct for `exportFormat`, `exportName` and `currency`. A wrong type means no report is created, per the type table in the tres-report-create skill of the TRES Finance plugin.